**Q: Is there a definition of done for the intake and assessment part of the Prior Authorization Review skill?**

There is. Subskill 1 (Intake & Assessment) of the skill in the anthropics/healthcare repository has a quality checklist of nine items to satisfy before it completes:

- Request ID generated
- Provider credentials verified
- ICD-10 codes validated with details
- CPT/HCPCS codes validated via CMS Fee Schedule
- Coverage policy identified (or documented as not found)
- All policy criteria evaluated
- Recommendation generated
- Assessment file created with valid JSON
- Audit justification document created with all citations and evidence

The policy item can be satisfied without a match, provided the absence is documented. The last two items refer to `waypoints/assessment.json` and `outputs/audit_justification.md`.